**What output quality guidelines control**

Output quality guidelines are a list, written into a prompt for Claude, of the qualities the response should have. The Claude Academy course Building with the Claude API names four things they help control:

- the length of the response
- its structure and format
- specific attributes or elements to include
- tone or style requirements

They are one of two main ways to make a prompt specific, the other being steps for Claude to follow.